**Does a blocked build in my plugin pipeline take the plugin away from members?**

*Our Claude Plugins API release pipeline is past setup, and tonight's build got held by its content scan. Are users affected, and how should the next run re-check it?*

Members are not affected. For a new build the plugin is already pinned, so they keep the served version, the one they currently receive, in the meantime. To check again, have a later run skip the upload and start at the step that checks the new version's scan, using the ID you kept. Nothing stops you from uploading later builds, and any upload you make should go in as the next build. After you promote a later build, stop checking this one.